Midway through a multi-page read from the Compliance API, a request may be refused with an instruction to wait some seconds. The client should not move its cursor forward at that point. It holds its place in the results, lets the seconds in the `retry-after` header pass, and retries. The status that calls for this handling is 429 Too Many Requests.